**Q: I assumed updating a Claude Managed Agents agent meant resending its whole config. If I leave out `tools` and `model`, do they get wiped?**

They stay as they are. Every body parameter of the beta Update Agent endpoint (`POST /v1/agents/{agent_id}`) is optional, and a configuration field you omit keeps its current value. That covers `name`, `system`, `model`, `tools`, `skills`, `metadata` and the other configuration fields. To change only the description, this body is enough:

```json
{
  "description": "updated"
}
```

Omitting a field differs from sending an empty one. For `system` or `description`, an empty string or null clears the value, and for `tools` or `skills`, an empty array or null does the same. Leave the key out entirely when you want it preserved.